**Our tunnel's page in claude.ai has a little Beta badge. Does that matter when I push a config edit to an MCP tunnel in Claude Enterprise?**

It matters. The **Beta** badge marks a research preview tunnel. Two other signs mean the same thing, and any one of the three is enough: the page shows **Beta token**, or it lacks a **Connect tokens** section. For such a tunnel, read the guidance on upgrading from research preview before you deploy a change.

One more case has a step that comes first. If your change moves the tunnel to a new release, begin with the upgrade procedure for new releases. It verifies and prepares the release, and only then hands you over to the deployment steps for Helm, Argo CD, `kubectl apply` or Docker Compose.